**Q: Can we stack conversion and unfair competition claims on top of a trade secret claim? Does the ip-legal triage say anything about that?**

It raises the issue as a preemption flag. The infringement-triage skill in the ip-legal plugin of Anthropic's claude-for-legal repository tells Claude to flag preemption wherever state tort claims such as unfair competition, conversion or breach of confidence might be preempted by the UTSA (the Uniform Trade Secrets Act as adopted in the relevant state). The skill notes that jurisdictions differ: some preserve contract claims, while others preempt most tort claims that address the same facts. The triage marks the risk and does not resolve whether your additional claims survive, which is a call for counsel.